A bird-identification helper on the Claude API had hovered at the same eval score for weeks. Then a teammate rewrote the script that summarizes results, and the next report showed a huge jump, though the prompt edit shipped alongside it was tiny.

A jump like this can be a phantom breakthrough, created by aggregation and not by the model. Two mixups are known causes. One is mean versus sum: grades get added where they should be averaged. The other is per-rep versus per-case: an eval that runs each case several times (reps) has figures at both levels, and one can be mistaken for the other. To rule both out, the developer ignores the aggregate field, takes the per-case `grade` values from the raw rows and recomputes the headline score before reporting any improvement.